The `nda-review` skill in the commercial-legal plugin of Anthropic's claude-for-legal repository is not invoked directly by users. Its frontmatter carries this setting:

```yaml
user-invocable: false
```

Instead, the plugin's `/commercial-legal:review` command loads the skill when it detects that the document is an NDA, a non-disclosure agreement. Once loaded, the skill triages that agreement as GREEN, YELLOW or RED.